**Prompt text for an Opus executor that skips the advisor**

*My `claude-opus-5` executor under-calls the advisor tool (beta, Claude API). What do I add?*

Once you've seen it skip useful consults with the stronger advisor model, add Anthropic's two-paragraph checkpoint to the system prompt:

```text
Call advisor for design, architecture, and risk questions where you won't touch a file. If your response would be analysis or a recommendation with no other tool calls, call advisor first. That judgment call is exactly where a second opinion is highest-value. (This does not apply to simple factual lookups or arithmetic; those you answer directly.)

Hard rule: your first write_file, edit_file, or state-changing bash call on a task must be preceded by an advisor call in the same or an earlier turn. Read-only orientation commands (ls, cat, grep, find) are not state-changing. This is a checkpoint, not a difficulty judgment. It applies to one-line edits too.
```